**Q: A profile update for Claude Code managed settings lists "name" as updated, but the name looks exactly the same as before. I assumed that list was a diff. Is this a bug?**

It is working as designed. On an `org_claude_code_managed_settings_profile_updated` activity from the Claude API's compliance feed (`GET /v1/compliance/activities`), the optional `updated_fields` array reports which fields the update request carried. It does not compare old and new values. Its entries are `"name"`, `"settings"`, or both. A request that wrote the profile's name with the value it already had still gets `"name"` listed, and the same applies to `"settings"`. Read `updated_fields` as a record of what the request wrote, and don't treat an entry as proof that the value changed.